**System prompt absent from later turn spans**

*With Full content on, the second turn span of my Claude Managed Agents thread has no system prompt. Where is it, and which attributes hold the conversation?*

Open the thread's first `anthropic.session.turn` span, where the system prompt is in `gen_ai.system_instructions`. Full content is the OpenTelemetry content mode that includes prompts and responses (`content` in the SDK), and the default mode is Metadata only. Under Full content, a turn span's `gen_ai.input.messages` has the input: your messages and tool results, `system.message` events, and messages from other threads. Its `gen_ai.output.messages` has the agent's messages, tool uses, and tool results. Destinations of organizations with a HIPAA or FERPA data-handling restriction export only metadata, whatever the mode.